SIGTERM, sent for example with `kill` or by a process supervisor, stops a non-interactive Claude Code run (`claude -p`) with exit code 143. Claude Code leaves the turn that was in progress unfinished and records no result for it. To end the turn instead, send SIGINT or call the Agent SDK's `interrupt()` before stopping the process.